Claude Academy, Anthropic's educational offering for learning to use AI, invites feedback across its materials. According to Anthropic's post of August 20, 2026, every course, tutorial and use case gives learners the chance to share two things: what worked for them and how Anthropic can improve. The company addressed learners directly on the point, writing, "We welcome your feedback about what learning works best for you."